With the school play over, a drama teacher no longer needs the line-rehearsal partner she built on the Claude API, and she wants to end her Claude Max subscription. Some of this cycle's included API credits are unspent, and she would like students to use the app a few more days.

She can. Canceling a Claude Max, Ultra, or Team plan stops new credits when the plan ends, but credits already in the Claude Console organization stay usable until they expire. The same rule covers a refund and a downgrade to an ineligible plan such as Free or Pro. Unused credits expire at the end of the billing cycle (monthly on annual plans) without rolling over, and the Console's Billing page lists the expiry date. Running the app beyond that date takes purchased credits.